**Why many Claude Code skills are reported as `"custom_skill"`**

A skill usage report dominated by `"custom_skill"` reflects a placeholder: Claude Code's OpenTelemetry export uses it in place of the real name for skills that users define and for skills from third-party plugins. The owning plugin and its marketplace are likewise omitted unless the plugin comes from an official marketplace. Setting `OTEL_LOG_TOOL_DETAILS=1` reveals all three, filling in `skill.name` and, for plugin-provided skills, `plugin.name` and `marketplace.name` on the `claude_code.skill_activated` event.